# Design note: three events behind a pane in a Claude Code mod

A Claude Code mod that shows a pane on demand splits the work across three event handlers. A pane is a sidebar beside the transcript when the terminal is wide and fullscreen, and otherwise a framed region above the prompt. All three handlers live in the `register(on)` function that the mod's JavaScript entry module exports:

```javascript
export function register(on) {
  on('session.start', async ($, e, next) => {
    await $.command.register({ name: 'gallery', description: 'Open the sample pane' })
    return next(e)
  })

  on('command.run', { command: 'gallery' }, async ($) => {
    await $.ui.open({ id: 'gallery', focus: true, closeOnEscape: true })
    return {}
  })

  on('ui.render', { component: 'Pane' }, async ($, e, next) => {
    if (e.requestId !== 'gallery') return next(e)
    const { Box, Text, Button, Input, Select, Link, Markdown, Code, Raster, Svg } = $.ui.resolve(e)
    return Text({ children: ['Plain text'] })
  })
}
```

**Declaring the command.** `session.start` is where `$.command.register` adds `/gallery`. The handler finishes with `return next(e)`.

**Opening the pane.** The `command.run` handler takes the filter `{ command: 'gallery' }`, which ties it to that one command. It calls `$.ui.open` and returns an empty object.

**Drawing the content.** The `ui.render` handler is filtered to `{ component: 'Pane' }`. It compares `e.requestId` with the `id` that was given to `$.ui.open`, and passes any other pane on with `next(e)`. For its own pane, it gets the element functions from `$.ui.resolve(e)` and returns an element.

Two strings link the handlers. The command `name` matches the `command` filter, and the pane `id` matches the `requestId` check. Both happen to be `gallery` in this mod.